"Allow GitHub access" is a configuration recipe for Anthropic Sandbox Runtime (srt), the tool that enforces filesystem and network restrictions on processes. It puts four entries in `network.allowedDomains`, which the README describes as all necessary endpoints: `github.com`, `*.github.com`, `lfs.github.com` and `api.github.com`. Writes are permitted in the current directory through `"allowWrite": ["."]`.

```json
{
  "network": {
    "allowedDomains": [
      "github.com",
      "*.github.com",
      "lfs.github.com",
      "api.github.com"
    ],
    "deniedDomains": []
  },
  "filesystem": {
    "denyRead": [],
    "allowWrite": ["."],
    "denyWrite": []
  }
}
```